To pin a FHIR resource's type or restrict a field to its value set in a Pydantic v2 model, the field is annotated with `Literal` from `typing` instead of using `const=True`. Two lines of a Patient model illustrate it:

```python
resourceType: Literal["Patient"] = "Patient"
gender: Literal["male", "female", "other", "unknown"] | None = None
```

The first gives `resourceType` a single permitted value, and the second leaves gender optional with a default of `None`. This guidance comes from the fhir-developer-skill, part of Anthropic's Claude for Healthcare plugin in the anthropics/healthcare repository.